**Q: Endpoint for adding an external key config to our Anthropic organization?**

Use Create External Key in Anthropic's beta Organization API. It is a `POST` to the external keys path, with no ID in the URL:

```
POST /v1/organizations/external_keys
```

The call creates an external key config owned by the caller's organization, meaning the organization making the request. External key configs have their own set of endpoints, separate from the API key endpoints under `/v1/organizations/api_keys`. A `GET` on the same path lists the configs in the caller's organization, and the endpoints that act on a single config (get, update, delete and validate) take its ID as `{external_key_id}` in the path.